Students using a math-tutoring app sometimes type a follow-up and see no response for a while. The status shows the agent as busy, though no tool appears to be working.

The app is built on Claude Managed Agents (beta, header `managed-agents-2026-04-01`) with async tools, and its agent consults an advisor model, a model that it asks for advice. During that consultation the thread's status remains `running`, and a message can wait until the advice arrives. The developer can have the interface explain the delay rather than report a fault.

The developer also wonders whether async tools extend to the advisor itself. They don't: async tools apply neither to an advisor's thread nor to the thread of an outcome evaluation. Advisors and defined outcomes are still supported features in a session that has async tools.